# Decision Guide: Choosing a Plugin Command Pattern

The command-development skill in the plugin-dev plugin (anthropics/claude-plugins-official) describes three patterns for slash commands bundled in a Claude Code plugin. Each builds paths from `${CLAUDE_PLUGIN_ROOT}`, the environment variable for the plugin's absolute path.

**If behavior depends on a settings file, use the configuration-based pattern.** An argument selects the file: `@${CLAUDE_PLUGIN_ROOT}/config/$1-deploy.json`, where `$1` is the environment name and `@` includes the file's contents. A fixed file is loaded as `@${CLAUDE_PLUGIN_ROOT}/config/settings.json`.

**If output must follow a set structure, use the template-based pattern.** The example loads `@${CLAUDE_PLUGIN_ROOT}/templates/docs.md` and generates documentation that follows it. `@${CLAUDE_PLUGIN_ROOT}/templates/report.md` is another template reference the skill shows.

**If several scripts must run, use the multi-script pattern.** It executes them inline and has Claude report workflow status:

```markdown
Build: !`bash ${CLAUDE_PLUGIN_ROOT}/scripts/build.sh`
Test: !`bash ${CLAUDE_PLUGIN_ROOT}/scripts/test.sh`
Package: !`bash ${CLAUDE_PLUGIN_ROOT}/scripts/package.sh`
```

A single script needs only one line, such as ``!`bash ${CLAUDE_PLUGIN_ROOT}/scripts/script.sh` `` or ``!`node ${CLAUDE_PLUGIN_ROOT}/scripts/analyze.js $1` ``, the latter paired with `allowed-tools: Bash(node:*)`.

Whenever bash is involved, weigh the skill's four bash practices. Limit scope in `allowed-tools` (the list of permitted tools) with `Bash(git:*)` rather than `Bash(*)`, although the skill's own multi-script and configuration examples declare `Bash(*)`. Stay away from destructive operations, plan for command failures, and keep commands quick, because slow ones delay invocation.

Finally, name the command. The skill suggests a descriptive action name, hyphenated if it has several words, perhaps with a plugin-specific prefix, and not a generic word like test or run. Namespaces group related commands, show in `/help` and prevent name conflicts. Fuller patterns are in `references/plugin-features-reference.md`.